An advisor who asks which contact details Schwab holds for a client is to receive those that came back from Schwab. Without such a request, Claude keeps mailing addresses, phone numbers and email addresses out of all fields and documents, although Schwab supplies them unmasked in the status feed, in document preferences and in account profiles. This instruction belongs to the Schwab read rules of the Claude for Financial Advisors plugin.